Chatting with an AI saves a scientist time only while the scientist is present, since each step needs direction. Delegating an entire workflow, and judging whether its output deserves trust, goes beyond that limit. A tested skill that performs part of the work in the scientist's own way and a weekly field-reporting agent are the results of studying this in "Learn to work agentically," part of Claude Academy's AI Fluency for Scientists (beta).